**Owner access for custom roles in Claude Enterprise**

Claude Enterprise lets an organization define custom roles, which govern the models, connectors, and features that members can use. Owners sit outside this system: they skip custom roles. For administrators this used to force a choice. They could give a person an Owner's admin permissions, or they could govern that person's models, connectors, and features, but they could not do both for the same person.

On October 20, 2026, Anthropic announced Owner access, a setting in beta on Claude Enterprise that removes the choice. When it is on, a custom role carries an Owner's full admin permissions, and the role continues to decide which models, connectors, and features its members use. Administrative power and usage limits can therefore apply to one person at once.

The grant has a ceiling. Owner access supplies the admin permissions of an Owner, and it does not extend to anything that only the Primary Owner can do. A member who holds a custom role with the setting turned on is a full admin working within that role's other limits, while actions reserved for the Primary Owner stay with the Primary Owner.